**The last step of an administrator's afternoon**

After finishing the login configuration for a museum audio-guide project, an administrator wants proof that it works before announcing it. He considers writing a test script, and he also has to tell curators which link to bookmark.

One action answers both needs on a self-hosted Claude Managed Agents server. The server's console, its browser interface, lives at the address that applications already call. If the audio-guide backend calls `https://cma.example.com`, the console opens at `https://cma.example.com/`.

To check the sign-in setup, he opens that address in a browser, clicks **Continue with SSO**, and signs in through the identity provider. A successful sign-in confirms the setup, and the same address is the link for the curators. If the console says that logging in isn't set up on this server, the administrator's setup still needs to be done.